`limit: Input should be less than or equal to 1000` is an example of the 400 `invalid_request_error` that a Claude Platform Compliance API list endpoint returns when `limit` is above its maximum. The number in the message is the maximum of the endpoint that answered. It is not a shared ceiling, because each list endpoint has its own `limit` range. Lower the value to that number or below and resend the request.